The URL for listing Managed Agents sessions on Claude Platform on AWS, `https://aws-external-anthropic.$AWS_REGION.api.aws/v1/sessions`, contains a region but no workspace. Anthropic's curl example for this beta List Sessions call of the Claude API names the workspace in a header instead, using the ID stored in `$ANTHROPIC_AWS_WORKSPACE_ID`:

```bash
-H "anthropic-workspace-id: $ANTHROPIC_AWS_WORKSPACE_ID"
```

The header that holds the workspace ID is `anthropic-workspace-id`.